**Q: My Managed Agents session on Amazon Bedrock logged a tool-use limit error. Did an API call fail somewhere?**

No request failed. In the beta Claude Managed Agents API on Amazon Bedrock, a `session.error` event whose `error` is a `BetaManagedAgentsToolUseLimitReachedErrorObject` means the turn hit one of two limits, and `message` says which. The first limit counts tool-use rounds, where a round is one model response that calls tools plus the running of those tools. The second counts consecutive model responses that each request a single tool call and are cut off by the model's output or context limit before the call is complete. None of those cut-off calls runs. To find the event, filter List Events by type:

```
GET /anthropic/v1/sessions/{session_id}/events?types[]=session.error
```